# Code Review: A Credential Report Built on the Compliance API Activity Feed

A pull request adds a Python list of values for the `activity_types[]` parameter of `GET /v1/compliance/activities`, the Compliance API activity feed. The report is meant to show how API credentials are created and obtained.

```python
CREDENTIAL_TYPES = [
    "platform_api_key_created",
    "platform_federated_authentication",  # successful workload logins
    "platform_federation_rule_created",   # shows claim conditions
]
```

**Comment 1: the second annotation is too narrow.** `platform_federated_authentication` records attempts, so it should not be labeled as successes. It also covers two actors: a federated workload identity attempting to exchange an OIDC token for Anthropic API credentials, and an OAuth app attempting to authenticate with a token from its identity provider.

**Comment 2: the third annotation is wrong.** An OIDC federation rule lets tokens from a federation issuer (a registered external identity provider) authenticate as a service account, a user or an OAuth app. Such a rule may also match on token claims or a condition expression, but `platform_federation_rule_created` leaves those out.

**Comment 3: mobile devices are missing.** An attested mobile device that attempts to exchange an Apple App Attest assertion for Anthropic API credentials is recorded as `platform_app_attest_authentication`.

**Comment 4: key updates are missing.** Creation of an API key is `platform_api_key_created`, and an update to one is `platform_api_key_updated`.

Revised version:

```python
CREDENTIAL_TYPES = [
    "platform_api_key_created",
    "platform_api_key_updated",
    "platform_federated_authentication",   # attempts: workloads and OAuth apps
    "platform_app_attest_authentication",  # attempts: attested mobile devices
    "platform_federation_rule_created",    # no claims or condition expression
]
```